Jaime DeLanghe, Chief Product Officer at Slack, spoke with Anthropic about human-agent teams, in which people and AI agents hand work back and forth. Her biggest piece of advice for organizations trying to implement such teams was to reimagine every workflow. She put it this way: "We're going to have to figure out how to change the ways that we're working, not just do more of the same kind of work faster. And that is going to be a team sport."